Allow rules for shell commands are treated in two ways by Claude Code's auto mode, the mode that sends tool calls to a classifier. Broad rules such as `Bash(*)` are dropped. Narrow Bash and PowerShell rules such as `Bash(npm test)` stay in effect by default, and Claude Code resolves them before the classifier runs. The exception is a command that carries per-command allowed domains, which isn't settled ahead of the classifier this way. `autoMode.classifyAllShell` changes the default.